# Hand-written history and the `clear_at` field

Not every conversation sent to the Claude Messages API was produced by Claude. Few-shot examples and transcripts imported from another system are history that the developer composes, and they interact with turn-scoped system messages in a way that is easy to miss.

A turn-scoped message is a system message with `clear_at: "next_user_message"` (beta, header `mid-conversation-system-clear-at-2026-08-21`). Its text is delivered only while no user message follows it. Consider this few-shot prompt:

```json
[
  { "role": "user", "content": "Summarize ticket A." },
  { "role": "system", "clear_at": "next_user_message", "content": "Answer in one sentence." },
  { "role": "assistant", "content": "The export job times out on large files." },
  { "role": "user", "content": "Summarize ticket B." }
]
```

The instruction never renders, because an assistant turn and a user message already follow it on the first request. An author who wants the model to read it should omit `clear_at`, so that it renders on every request. An author who does not should omit the message.

Importers face two further checks. First, `clear_at` is accepted only on role `"system"`, and only as `'next_user_message'` or `'never'`; a copy on a user or assistant message is rejected with "clear_at is only permitted on role 'system' messages". Second, placement rules for content-carrying system messages hold even for a cleared message. A `user` message immediately after it produces a 400 error, so an `assistant` turn has to separate them.

The freedom to tidy ends where real history begins. When resending a conversation that contains thinking blocks Claude returned, every message must stay exactly as sent, including `clear_at`. Dropping a cleared message, changing when it clears, or rebuilding it with a new timestamp makes later thinking blocks fail the prefix check on models with preserved thinking, and a 400 error can result.